**Q: My gut says webinars and podcasts are the heaviest lifts among the channels a company runs itself. Does Anthropic's marketing plugin agree?**

It does. In the Channel Selection Guide of the plugin's campaign-plan skill, webinars and podcasts are the two owned channels rated high effort, while blog/website and organic social are medium and email is low-medium. The guide lists webinars as best for education, lead generation and product demos, and their typical metrics are registrations, attendance and pipeline. Podcasts are listed as best for thought leadership and brand awareness, and the guide measures them by downloads and subscriber growth.